While rehearsing a new payment flow for a travel itinerary builder, a developer asks a colleague to approve the app on behalf of their second Claude organization. The colleague reports that the page wants a spending limit, which the developer's test script never mentioned.

This is expected with Linked billing, in beta on the Claude API. Until an app is live, the person who approves the link must also set a spend cap for the app. That requirement comes on top of the usual approval steps: signing in to Claude if needed, selecting the organization to link, and approving.

The developer adds the cap to the test script. The colleague also needs the Admin or Billing role in the test organization and a place on the app's **Test users** list, since only listed people can link an app before it is live.